**Worked example: reading one Claude Code Analytics API record**

The Claude Code Analytics API returns daily usage records for Claude Code. This is an excerpt of one record:

```json
{
  "date": "2025-09-08T00:00:00Z",
  "actor": {
    "type": "user_actor",
    "email_address": "developer@example.com"
  },
  "customer_type": "api",
  "tool_actions": {
    "edit_tool": { "accepted": 45, "rejected": 5 },
    "notebook_edit_tool": { "accepted": 3, "rejected": 0 }
  }
}
```

**When.** The `date` is a UTC timestamp. It matches a request made with `starting_at=2025-09-08`, a YYYY-MM-DD value that stands for midnight UTC on that day.

**Who.** The `actor` field identifies the user. Here the type is `user_actor`, which carries `email_address` and is used for people who authenticate through OAuth, the most common case. Someone authenticating with an API key would appear as `api_actor` with `api_key_name`.

**Which account.** The `customer_type` value is `api`, and the only other possible value is `subscription`. Under either value, the record describes usage authenticated against your Claude Console organization.

**How often proposals were accepted.** The `tool_actions` object counts the proposals from each Claude Code tool that the user accepted or rejected. The acceptance rate is worked out separately for each tool type as `accepted / (accepted + rejected)`:

- Edit tool: 45 / (45 + 5) = 90 percent.
- NotebookEdit tool: 3 / (3 + 0) = 100 percent.

One actor can have several records for the same day, so add up that actor's accepted and rejected counts before calculating a daily rate.